**How do I pick up citations as they stream in with the Anthropic Ruby SDK, and is there a running list?**

The SDK's streaming helpers include a `CitationEvent`, one of the event types that the Ruby SDK extends for the `MessageStream` returned by `client.messages.stream`. It exposes two values. `event.citation` is a single `Citation`, and `event.snapshot` is an `Array[Citation]` that includes all of the citations accumulated so far:

```ruby
event.citation # Citation
event.snapshot # Array[Citation] including all of the accumulated citations so far
```

So the running list already exists, and you don't need to collect citations into your own array. Read `event.citation` to handle the citation on that event, or read `event.snapshot` to redraw the complete list up to that point.